# The Timeline of a Failed Claude API Request

The error that an Anthropic SDK hands to your code depends on when the request failed. This page follows the timeline with Python class names. These error-handling patterns need the latest version of the SDK.

**No response comes back.** A network failure or a timeout leaves nothing to read. The Python SDK raises `anthropic.APIConnectionError` for errors that have no response.

**The API answers with an error.** Code can catch this at three levels: by one specific error code, by HTTP status, or as any other error response. With connection failure, that makes four kinds of catch.

**The SDK's retries come first.** Your `except` block is not always the first reaction to a failure. An error reaches application code only after the SDK's own retries, if there were any, have failed.

**A stream has started.** At this point the API has already sent HTTP 200. A later problem travels inside the stream as an error event, a message that reports the error. The SDK doesn't retry the request in this case.

Streaming calls can also fail at two other points:

| Moment | What your code sees |
|---|---|
| Before the stream starts | The ordinary errors, caught by code, status or connection failure, or as any other error response |
| Connection drops in mid-stream | No error event arrives |

The second row carries a warning. A dropped connection looks like a job for `anthropic.APIConnectionError`, but that branch might not catch a drop that happens after the stream has begun. The Claude API's list of SDK error types shows what does catch it.